**Threshold compaction (`compact_20260112`) after an on-demand summary**

Threshold compaction, identified as `compact_20260112`, compacts a Claude conversation at a token threshold. It can't run on a request that carries a signed `compaction` block. That block is the output of on-demand compaction (beta, header `compact-2026-09-04`): a readable summary plus a signature, sent first in `messages` in place of the messages it summarizes. The restriction covers every request in which the signed block is present.